The connection string for restoring self-hosted Claude Managed Agents on Kubernetes names the `<database>` and `<role>` used in the restore. Look for it in `migrate.database.url` in the server values file, and use `database.url` if that isn't set. To load the backup, change the database to `<database>_restored`. Leave out any password, since the command prompts for it, and point any certificate path at a copy on the machine where you run the command.